`sub` identifies a user to your app in signing in with Claude (beta), and its value differs from one OAuth app to another. The same person signing in through two of your apps shows up with two distinct identifiers, which can lead to two accounts. For that reason, keep sign-in on a single production app for as long as your integration exists.